Checking disk and memory with `df -h && free -m`, listing Python processes with `ps aux | grep python`, and extending the search path with `export PATH=$PATH:/new/path && echo $PATH` are routine administration steps. They correspond to checking resources, managing processes and setting up the environment. To let Claude ask for such steps, a developer includes the bash tool in a Claude API request. Claude does not execute anything itself; the application runs the requested command and sends back the result.